A support engineer at a software reseller looks for a user profile that existed on Claude Platform last month and cannot find it. He asks two colleagues, and neither remembers touching it or its settings.

The Claude Compliance API's activity feed, `GET /v1/compliance/activities`, has activity types for user profile events. `platform_user_profile_deleted` records that a user profile was deleted. `platform_user_profile_google_managed_data_controls_updated` records that the Google-managed data controls of a user profile were updated. He passes both to the `activity_types[]` filter to see deletions and control changes in one list:

```http
GET /v1/compliance/activities?activity_types[]=platform_user_profile_deleted&activity_types[]=platform_user_profile_google_managed_data_controls_updated
```

A similar name belongs to a different object: `platform_google_managed_project_data_controls_updated` concerns the controls of a Google Cloud project, not those of a user profile.